**An extra step for organizations with Legacy ZDR and a BAA**

Two agreements with Anthropic, held together, add a step to the setup of Enterprise Frontier Safeguards (EFS, beta) on Claude Platform. They are a Business Associate Agreement (BAA) and a Legacy Zero Data Retention (ZDR) arrangement. An organization that has both, and already has EFS access, meets the step every time it enables EFS on a workspace. What the Claude Console presents is a mandatory checkbox about protected health information.